A data analyst, Rosa, runs `/setup-bedrock` in Claude Code and picks the AWS profile detected in her `~/.aws` directory. The wizard sits on the credential check, then reports:

```
Timed out after 60s waiting for AWS
```

The Amazon Bedrock setup wizard shares its time limit with AWS credential chain resolution, which is 60 seconds by default. The limit applies to each AWS call the wizard makes while verifying credentials, and also to the credential lookup that precedes each model check. Rosa's message is the one shown when a check during credential verification runs past it.

Authenticating with an Amazon Bedrock API key is the exception, where the wizard doesn't apply this limit. For an interactive sign-in that legitimately needs longer, such as browser-based SSO with MFA, `CLAUDE_CODE_AWS_CHAIN_RESOLVE_TIMEOUT_MS` raises the limit in milliseconds.